Stale credentials take a different form for each way Claude Desktop on 3P authenticates outside in-app Google sign-in: a gcloud CLI sign-in that isn't current, a helper script whose printed token isn't current, or a distributed credentials file holding or pointing to a credential that's no longer valid. An administrator connecting to Claude Models on Google Cloud (Anthropic managed), the Anthropic-operated Claude API billed through Google Cloud, checks whichever one matches the deployment. The trigger for this check is an error about missing or expired credentials, or an HTTP 401.